`sandbox.filesystem.allowWrite` is the setting in `~/.claude/settings.json` that a user edits for the local data writes of Anthropic's Claude for Healthcare plugin. The entry to add is this directory:

```
~/.claude/data/healthcare
```

The plugin's conventions describe it as a one-time step performed by the user. Subagents and Workflow workers inherit the setting, so they need no entry of their own.